**Q: Each of my local MCP servers already has its own narrowly scoped static token. Is there a stronger setup, and should I do anything when I uninstall a server?**

The step beyond static tokens is short-lived credentials. Have a secrets manager or broker issue them to each Model Context Protocol (MCP) server at launch time, in place of a fixed token. Uninstalling needs one follow-up as well: if you decide to remove a server, rotate anything that it held. Both measures build on the basics, which are passing secrets through per-server configuration in the client and keeping each credential to the smallest scope that works.